Authoritative status lives in the task tracker, which is why ~~project tracker (the placeholder for that category of tool) leads when a user asks where a piece of work stands. Real-time discussion in chat is weighted second, status docs and reports in cloud storage third, update emails fourth and wiki project pages fifth. Used to weight results and not to skip tools, this is the status-query order given in source-management, a skill of Anthropic's Enterprise Search plugin.